**Safety Cases API: 404 on every message read**

A 404 error on every message read (a Safety Cases API request to read a flagged message) is handled in two stages. First, check your requests against the limits on message reads and try again later. If the errors continue, contact your Anthropic account team about two possible causes: Anthropic hasn't turned on message reads for your organization, or your organization no longer has Anthropic's approval to turn off Anthropic Human Review.